**Q: My workspace is filling up with agents, sessions and vaults from Claude Managed Agents experiments. What operations do I have for managing them, and are they consistent across types?**

Mostly. Agents, environments, sessions, vaults and credentials all expose list, retrieve, update and archive. Delete is the exception, available only for some resources. For agents in the Anthropic Python SDK, where `agent` is one you created earlier:

```python
listed = client.beta.agents.list(limit=5)
print(f"workspace has at least {len(listed.data)} agents")

retrieved = client.beta.agents.retrieve(agent.id)
print(f"retrieved agent: name={retrieved.name} version={retrieved.version}")
```

List results arrive in `.data`, here capped at five by `limit=5`. Retrieve takes the agent's ID and returns fields such as `name` and `version`.